**Do I need to add `api.anthropic.com` to `allowedEgressHosts` for Claude Code's usage telemetry to get through?**

No entry is needed there. In Claude Desktop on third-party (3P), Claude Code sends its usage telemetry from outside the agent's sandbox, so `api.anthropic.com` doesn't have to appear in `allowedEgressHosts`. The place to open it is your network perimeter. Claude Code's usage telemetry belongs to the non-essential telemetry category, the one controlled by `disableNonessentialTelemetry`, and it goes to `api.anthropic.com`. While that category is on, allow the host at the perimeter.